The MCP Infrastructure Working Group of the Model Context Protocol project has three initial Leads. David Soria Parra (DSP) of Anthropic uses the GitHub handles @dsp and @dsp-ant. Den Delimarsky, also of Anthropic, is @localden on GitHub. Sambhav Kothari of Bloomberg is @sambhav. All three hold the Lead role for the initial term.